`$(ant auth print-credentials --access-token)` is a shell command substitution: the shell runs the `ant` CLI command inside the parentheses and inserts its output in place. Because the command prints the active profile's access token, the expression can sit directly in the `Authorization` header of a `curl` request to the Claude API:

```bash
-H "Authorization: Bearer $(ant auth print-credentials --access-token)"
```